The paused-turn limitation on mid-conversation tool changes (beta, select models, Claude Messages API) concerns an `assistant` turn that ends in a server tool result. A `role: "system"` message directly after such a turn may hold `text` blocks, but the API does not accept `tool_addition` or `tool_removal` blocks there. To change Claude's tools, resume the paused turn and carry the change in the next `system` message.